A product manager at a recruiting agency wants an AI assistant that works out for itself what it can do with Zoom, because nobody can predict what recruiters will ask. A fixed script would not cover that. The partner-built Zoom plugin in Anthropic's knowledge-work-plugins repository has a guide, "APIs vs MCP Routing," whose decision matrix points to the `zoom-mcp` skill.

Four primary requirements lead to that route: AI interaction, dynamic tool discovery, AI Companion workflows, and external AI interoperability. The matrix explains the choice in one note: "Agent chooses tools contextually through MCP." Zoom MCP is the option that the guide calls best for AI-driven tool-based workflows. The manager's assistant involves both AI interaction and dynamic tool discovery, so the request goes to `zoom-mcp`. Deterministic work such as scheduled jobs appears in a separate row and goes to `zoom-rest-api`.